Workspace floor maps in the Zoom Rooms API are handled by three operations on three different paths, according to `rooms.md` in the partner-built Zoom plugin (anthropics/knowledge-work-plugins). One POST adds or updates a map, a GET retrieves a location's map, and a DELETE removes it. The read and delete paths both take a `{locationId}`, and the delete path ends in `background`.

```
POST   /workspaces/floormap/files
GET    /workspaces/locations/{locationId}/floor_map
DELETE /workspaces/{locationId}/background
```